**Q: I'm new to MCP SDK development. I reported a glitch that only shows up in a really unusual situation, and it got labeled `P3`. What does that tell me?**

`P3` is the priority label that Model Context Protocol (MCP) SDK repositories use for nice-to-haves and rare edge cases. A glitch that appears only in an unusual situation counts as a rare edge case, so the label suits your report.

It is the last of four priority labels. Ahead of it come `P0` for critical problems, `P1` for significant bugs affecting many users, and `P2` for moderate issues and valuable feature requests. Priority labels are applied only to actionable issues, so receiving `P3` also indicates that the issue was judged to be something that can be acted on.